The vault permissions on Claude Models on Google Cloud (Anthropic managed), where a vault holds credentials, number seven. `vaults.create` (for `POST /v1/vaults`), `vaults.update`, `vaults.archive`, `vaults.delete` (for `DELETE /v1/vaults/{vault_id}`) and `vaults.verify` are held by the predefined IAM roles `roles/claude.admin` and `roles/claude.user`. `vaults.get` and `vaults.list` are held by those roles and by `roles/claude.viewer` as well.